**Messages and Models in the Anthropic Python SDK**

The Anthropic Python SDK groups its API calls into resources, which are attributes of the client object. Two of them are `client.messages` and `client.models`. In the signatures below, `client` is an SDK client instance and `**params` stands for the request's keyword arguments.

Three methods sit directly on the Messages resource. The first, `client.messages.create(**params)`, sends POST /v1/messages and gives back a `Message`. The second, `client.messages.stream(*args)`, is the streaming method. Its return value is a stream manager, typed as either `MessageStreamManager[MessageStream]` or `MessageStreamManager[MessageStreamT]`, so code written to receive a `Message` from `create` gets a different type when it switches to `stream`. The third method, `client.messages.count_tokens(**params)`, has an endpoint of its own, POST /v1/messages/count_tokens, and its result is a `MessageTokensCount`.

The Models resource has two methods, and both issue GET requests. A call to `client.models.list(**params)` goes to GET /v1/models and returns `SyncPage[ModelInfo]`, a page whose items are `ModelInfo` objects. When the model's identifier is already known, `client.models.retrieve(model_id)` goes to GET /v1/models/{model_id} and returns one `ModelInfo`.

```python
def look_up_count_and_send(client, model_id, count_params, message_params):
    info = client.models.retrieve(model_id)                 # ModelInfo
    count = client.messages.count_tokens(**count_params)    # MessageTokensCount
    message = client.messages.create(**message_params)      # Message
    return info, count, message
```

This function makes three requests to three paths: /v1/models/{model_id}, /v1/messages/count_tokens and /v1/messages.